An expense-report assistant marks every job "done" as soon as Claude stops requesting tools. Occasionally a job marked done has no usable final summary, and the developer can't see why.

On the Claude API, an application running its own tools loops while the response's `stop_reason` is `"tool_use"`. Any other stop reason ends the loop, including `"end_turn"`, `"max_tokens"`, `"stop_sequence"`, and `"refusal"`. Leaving the loop therefore has two possible meanings: Claude produced a final answer, or it stopped for another reason that the application should handle.

The fix is to read `stop_reason` after the loop exits instead of treating every exit as success. She gives values such as `"max_tokens"` and `"refusal"` their own handling. Those four values are examples rather than a full list, so she adds a default branch as well.